An evaluation harness, as described in Anthropic's article "Don't let infrastructure slow down your agent build" (December 14, 2026), runs test cases against an agent and scores the results. It loads each test case, starts a trial on the agent runtime, runs the graders once the agent finishes, and writes results to the observability platform. All of this should be possible with one command. During an eval, the agent's changes are saved to a log instead of real systems, and the graders check that log. Without a harness, hand-run evals fail at scale and runs stop being comparable.